A solutions architect at a hotel chain has three teams building customer support tools. One builds for agents inside the Zoom client, one for the booking website, and one for the phone app. She wants a single design that all three can share.

The partner-built Zoom plugin, a Claude plugin in Anthropic's knowledge-work-plugins GitHub repository, includes a Contact Center Architecture and Lifecycle document under `skills/contact-center`. It defines a stable architecture pattern meant to work across Zoom Contact Center app, web, and mobile integrations, which matches her three teams.

The pattern has four layers. The Integration Surface is where the integration runs. The Engagement State Layer holds the current `engagementId`, status, and draft data. The Channel Service Layer covers Chat, Video, ZVA, and Scheduled Callback. The Persistence Layer caches per-engagement state, with optional backend storage. She can give each team the same four-layer outline.